**What order should I try things in when a Claude support chatbot outgrows its original design?**

Begin with the less exhaustive options and leave new architectural layers for later.

- Improve the prompts. Make sure you're getting the most out of them by optimizing through prompt engineering.
- Add tools. Give the prompt additional tools, which can include prompt chains, and see whether that achieves the functionality you need.

The application architecture can evolve as the chatbot's complexity grows, but consider those two options before adding further layers to it. A separate intent classifier that routes the customer's first query is one example of such a layer. It suits chatbots with incredibly varied tasks and requires an additional call to Claude that can increase latency.